Dmitri's batch job stores one database row per product review. Occasionally Claude asks for two functions in a single reply, so he wrote a filter that throws away the extras. The Claude API can prevent them instead. Forcing a tool through the `tool_choice` parameter ensures that the named tool is called but leaves Claude free to call others in parallel. To get exactly one tool call, he passes `disable_parallel_tool_use=True` inside the `tool_choice` object, next to `type` and `name`. In the Python SDK:

```python
tool_choice={
    "type": "tool",
    "name": "print_sentiment_scores",
    "disable_parallel_tool_use": True,
}
```

The setting belongs within `tool_choice` itself. Because type `tool` is a forced mode, Dmitri needs a model that accepts it, such as Claude Haiku 5.5 (`claude-haiku-5-5`). Claude Opus 5.5, Claude Sonnet 5.5 and Claude Fable 5.1 reject forced `tool_choice` with a 400 error.